**Can I put my own database's customer key in the profile header?**

*First week on Claude's linked billing beta. Our customers already have IDs in our CRM, so I sent one in `anthropic-user-profile-id` and got a 400 with nothing in the way of an error code.*

That header accepts only the ID of a user profile that belongs to your own organization on Claude Platform. The Claude API rejects an ID that is malformed, and it rejects one that isn't among your organization's user profiles. Both cases return `400 invalid_request_error` with no error code. A key from your CRM isn't a user profile ID, so look up the ID of that customer's user profile and send it instead.

Leaving the header off entirely is a separate error: with `bill_to: "user_profile"` and no customer access token, you get 400 `user_profile_required`.